Adspirer Marketing Analytics & Attribution, a read-only Claude marketplace plugin, supplies multi-touch attribution context across a user's paid channels. It also offers competitor ad research, shown beside the user's own creatives. The listing states the purpose of its attribution and funnel analysis in these words: "so you can see where budget is being over- and under-credited".